Two colleagues at a logistics startup are each prototyping a bot that fixes code on its own. Amara works on the Node.js back end, and Jun writes the data scripts in Python. Jun pasted Amara's package name into his installer, and they now wonder what each of them should be installing.

Both need the Claude Agent SDK, the kit for building autonomous AI agents, but its package name depends on the language. On npm, the TypeScript package is scoped: `@anthropic-ai/claude-agent-sdk`. The Python package has no scope and is simply `claude-agent-sdk`.

Amara installs the TypeScript SDK:

```bash
npm install @anthropic-ai/claude-agent-sdk
```

Jun installs the Python SDK inside an activated virtual environment:

```bash
pip install claude-agent-sdk
```

In code, Amara imports from `"@anthropic-ai/claude-agent-sdk"`, while Jun imports from `claude_agent_sdk`, written with underscores.